If a Claude artifact refuses to be shared outside a Team or Enterprise organization, check two things: whether it connects to other websites, and whether it holds an uploaded file whose check is unfinished or failed. Either condition keeps it internal, no matter that External sharing and Email invitations outside your organization are both on. Being a doc, using connected apps, or asking Claude questions is not a barrier, since such artifacts may go outside whenever those settings permit.